A backend developer spends most of her day in the terminal with Claude Code, while her team plans its work in Asana. Each time she finishes a fix, she switches to the browser to look up a project or move a task to a colleague, and she would like to stay where she is coding.

The Asana plugin in the Claude plugin marketplace is built for this. It is a project management integration that links Claude Code to Asana's V2 MCP server, located at https://mcp.asana.com/v2/mcp. Through that connection she can create and manage tasks, search projects, update assignments and track progress from Claude Code. Installing it is not the whole job: the plugin needs a one-time setup of her own Asana OAuth app, which she starts by running `/asana-setup` after installation.